**Parallel tasks versus alternative approaches in VS Code**

Running more than one conversation in the Claude Code VS Code extension comes in two forms. For a separate task alongside the current one, open the Command Palette with `Cmd+Shift+P` (Mac) or `Ctrl+Shift+P` (Windows/Linux) and run **Claude Code: Open in New Tab** or **Claude Code: Open in New Window**. When you'd like to keep the history so far and test a different approach from there, wait until Claude finishes its response, then type `/fork` in the prompt box.